# Forum thread: "`ant apply` rejects my vault file"

**Question.** We keep our Claude API agents as Markdown files and apply them with the `ant` CLI. I wrote a vault the same way, as `vaults/team.md`, and `ant apply` refuses it. What is wrong?

```markdown
---
display_name: Team vault
---

Shared by the review agents.
```

**Answer.** The sentence below the frontmatter causes the refusal. When a resource is written in Markdown, the prose has to land in a text field, and each kind has its own: agents use `system`, environments and memory stores use `description`, and deployments send it as the message that opens each session. Vaults lack such a field, so prose in a vault Markdown file is refused.

Write `vaults/team.yaml` instead:

```yaml
display_name: Team vault
```

You may add `metadata`. Those two keys are all that a vault file accepts.

**Follow-up.** My CLI runs `ant apply` fine for agents. Is it new enough?

**Answer.** Not necessarily. The command needs 1.30.0, while vault files need 1.34.0 or later.

**Follow-up.** How do I know which keys belong in files for other kinds?

**Answer.** Each file contains the request body for that kind's create endpoint, expressed as YAML, JSON or Markdown. Skills are the exception: one skill is a directory with `SKILL.md` at its root, by convention under `skills/`, and it is uploaded as a single bundle.

To inspect the fix safely, run:

```bash
ant apply vaults/team.yaml --dry-run
```

This shows the detailed plan and exits, leaving everything unchanged. Since the vault is new, you see its fields; an update would appear as a field-by-field diff. Answering `d` at the interactive prompt displays the same details.